A boutique firm is advising on a healthcare acquisition whose data room is hosted on Intralinks, and its systems lead needs the review agent to fit both the platform and the deal type.

The `diligence-grid` template in Anthropic's anthropics/claude-for-legal repository enables Box and Google Drive by default. Teams that run iManage or Datasite as their primary system flip the `default_config` in `agent.yaml`. When the virtual data room is Intralinks or Datasite, an entry must be added to `mcp_servers` and `tools` with the matching MCP URL, which is the step this firm needs.

For the columns, the default schema is the M&A diligence standard in `corporate-legal/skills/tabular-review/references/ma-diligence-columns.md`. That reference has additions for tech/IP, healthcare, real estate, government contractor and regulated financial deals. The systems lead customizes the schema with the healthcare additions.